To guarantee that every voice command becomes a calendar entry, a salon-booking assistant sets `tool_choice` to `tool`. After a refusal, it tries to pick up where Claude stopped: it appends the partial assistant message, includes the refusal's token, and calls another model. The retry fails:

```text
fallback_credit_token: the appended-assistant retry form is not available for requests with a forced tool_choice; resend the original request body (without the appended assistant message) to redeem this token.
```

This error comes from fallback credit, the Claude Platform beta (`fallback-credit-2026-07-01`) that credits a retry for the first model's cache reads. A `tool_choice` of `any` or `tool` forces tool use, which rules out the continuing form. Drop the assistant message and resend the original request with the token, leaving `tool_choice` as it was so that the bodies match. If server tools also ran, the token can't be redeemed in either form.